To handle an overloaded or unavailable primary model, a Claude Agent SDK session can move to a backup model. Recovery is built in, because every new user turn begins with another attempt at the primary, which brings the session back after the outage ends. In this TypeScript configuration `claude-fable-5` is the primary, and the backup must differ from it or startup throws an error:

```typescript
const options = {
  model: "claude-fable-5",
  fallbackModel: "claude-opus-5",
};
```

The backup option is `fallbackModel` in TypeScript and `fallback_model` in Python.